`kubectl exec` is how you reach the tunnel client's `doctor` command on a Helm install of the Claude Enterprise MCP tunnel stack. The command shows how the client connects to Anthropic. Let the rollout end and confirm that the pod list has no old pod, then run `doctor` on every listed pod, replacing `<pod>` with its name. Use the install's own name if it isn't `mcp-tunnel`.

```bash
kubectl -n mcp-tunnel get pods -l app.kubernetes.io/component=gateway

kubectl -n mcp-tunnel exec <pod> -c tunnel-client -- \
  /tunnel-client doctor --config /etc/tunnel-client/config/tunnel-client-config.yaml
```